Samir Katz has been working in a terminal all morning on a mobile app's backend and would now rather continue in a windowed app, without losing his folder or the conversation he started. Claude Code 2.1.285 added a flag for exactly that handoff. Running it on its own opens the Claude desktop app on the current directory:

```bash
claude --desktop
```

To open the desktop app on a session instead of just the directory, Samir adds `--continue`, or `--resume` followed by a session ID:

```bash
claude --desktop --continue
claude --desktop --resume <id>
```

The first form suits a fresh start in the same project; the other two carry an existing session into the desktop app.